**How Claude Fable 5.1 thinks at `max` and `xhigh` effort**

`max` effort, and to a lesser degree `xhigh`, can lead Claude Fable 5.1 to think for longer before its reply begins. This matters most when one request calls for a long deliverable, such as a complete rewrite of a lengthy document. The model might draft much of that text inside its thinking and then produce it a second time as the reply. The consequences are a longer wait and a higher count of output tokens.